**Q: If I toggle Inference hooks off and on at the organization level, does enforcement pick up where it left off?**

It doesn't. The switch in question is **Allow for your organization**, found in claude.ai under **Organization settings**, on the **Data and privacy** page, in the **Inference hooks** section. Each time you turn it on, **Enforce verdicts** is forced off. A configuration that was enforcing earlier stays uninspected, and your AI security server (the endpoint that returns allow or deny verdicts) isn't contacted, until you turn **Enforce verdicts** back on yourself.

What the switch does provide is access to the Inference hooks settings page, whose breadcrumb reads **Data and privacy / Inference hooks**. The feature is limited to Claude Enterprise organizations.